**Why a pull request lists the Claude GitHub App as author**

A developer who asks Claude in a Slack channel to fix a deploy test will not find their own name on a resulting pull request. The author shown is the Claude GitHub App, and the reply in the Slack thread appears under the Claude app. Both are accounts belonging to Claude Tag, whose channel work is credited to the accounts it holds in each system.